A team runs a research agent on Sonnet 5.5 that calls a search tool many times per question. To keep it citing its sources, a developer plans a hook that adds "remember to cite" after each and every tool result. She is choosing between two ways to deliver it in the Claude API. One is a turn-scoped system message, a `role: "system"` message with `"clear_at": "next_user_message"` under the beta `mid-conversation-system-clear-at-2026-08-21`. The other is a `text` block placed after the `tool_result` blocks in the same user message.

On Sonnet 5.5 the hook itself is the problem: a per-turn reminder should not be sent after every tool result, in any form. Switching from one delivery method to the other does not get around that guidance. Reminders already sent in running conversations still stay in the history unchanged, because Sonnet 5.5 has preserved thinking, which treats deleting or rewording them as an edit.